**Can I use two skills in one Claude Code message? I remember that only the first slash command got picked up.**

That was the older behavior. Claude Code 2.1.199 (July 2, 2026) changed stacked slash-skill invocations, meaning several skill commands placed one after another at the start of a message, so that all of the leading skills load instead of just the first:

```
/skill-a /skill-b do XYZ
```

Here both `/skill-a` and `/skill-b` load, and `do XYZ` is the request. Two conditions came with the change. It applied to leading skills, so put the commands at the front of the message, and it loaded up to 5 of them. Before 2.1.199, only `/skill-a` would have loaded.